Claude Fable is Anthropic's most capable model tier. It sits above Claude Opus and is built for the toughest challenges. That capability has a price: Fable costs more than Opus, so it should be reserved for work where the extra capability is worth paying for. The current Fable model is Claude Fable 5.1, which a developer selects by passing `claude-fable-5-1` as the `model` parameter in a Claude API call.